After a weekend hackathon, Mei wants to put away the demo agent she built with Claude on Amazon Bedrock. She would rather run one shell command than write a program, and she is not sure what JSON to send.

No JSON is needed. Claude Managed Agents on Amazon Bedrock offers a beta Archive Agent endpoint, and curl can call it with a POST that carries no request body:

```bash
curl https://bedrock.$AWS_REGION.amazonaws.com/anthropic/v1/agents/$AGENT_ID/archive \
    -X POST \
    -H 'anthropic-version: 2026-10-21' \
    -H 'anthropic-beta: managed-agents-2026-04-01' \
    --aws-sigv4 "aws:amz:$AWS_REGION:bedrock" \
    --user "$AWS_ACCESS_KEY_ID:$AWS_SECRET_ACCESS_KEY" \
    -H "x-amz-security-token: $AWS_SESSION_TOKEN"
```

Before running it, Mei sets five environment variables: `AWS_REGION`, `AGENT_ID` (the agent's unique identifier), `AWS_ACCESS_KEY_ID`, `AWS_SECRET_ACCESS_KEY` and `AWS_SESSION_TOKEN`. The agent is chosen by the URL alone, and `-X POST` sets the method. On success, curl prints the agent object as JSON.